**Beta status of Managed Agents GitHub access**

GitHub access, the Claude Managed Agents feature for mounting repositories and making pull requests through the GitHub MCP server, has beta status on every model. Choosing `claude-opus-5-6`, `claude-sonnet-5-6` or any other supported model does not change that. Beta headers open experimental features before they become part of the standard API, and the header this feature requires is `managed-agents-2026-04-01`.